The admin tool at a bike-share company was built to view, edit and delete the settings that control Claude in each depot's Slack channel. In use, it turns out that some of its requests are accepted and the edits are not, even though the key has write access.

The tool calls the Claude Tag API, a beta API for Claude Enterprise organizations that configures Claude Tag, which is Claude answering mentions in Slack. One thing to check is the organization's own setup. Under a restricted compliance configuration, of which zero data retention is one example, only two HTTP methods are allowed: `GET` and `DELETE`. The restriction applies to the organization, so holding the `write:claude_tag` scope doesn't lift it. If it applies here, the developer has to limit the tool to requests that use those two methods.